A public library's reading-list generator, written in Ruby, sends Claude only a model, a token limit and a message. Its maintainer plans to move it from Claude Opus 4.7 to Claude Opus 5 and assumes that an otherwise unchanged request will behave the same way.

The absent `thinking` parameter means something different on each side of that move. On Claude Opus 4.7 and Claude Opus 4.8, leaving it out means no thinking. On Claude Opus 5, thinking is on by default: omitting `thinking:` runs adaptive thinking, exactly as if the request had sent `thinking: { type: "adaptive" }`.

After the move, code using the Anthropic Ruby SDK should be ready for `:thinking` blocks in `message.content` and read `.text` only where `block.type == :text`. To keep the earlier no-thinking behaviour on Claude Opus 5, send `thinking: { type: "disabled" }`, which is accepted only at effort `high` or lower.